One retrieved document often covers several topics, such as authentication, rate limits and error handling. A developer building a RAG (Retrieval-Augmented Generation) application on the Claude API can keep those topics under one `source` and one `title` while sending each as a separate text block. The place for them is the `content` array of a `search_result` block, the content type that lets Claude cite developer-supplied material.

```json
{
  "type": "search_result",
  "source": "https://docs.company.com/api-guide",
  "title": "API Documentation",
  "content": [
    {"type": "text", "text": "Authentication: All API requests require an API key."},
    {"type": "text", "text": "Error Handling: The API returns standard HTTP status codes."}
  ],
  "citations": {"enabled": true}
}
```